**Q: I'm writing a loop that reads every event in a Managed Agents thread. Can I just ask for page 1, page 2, page 3, and how will I know when to stop?**

Pagination here works with a cursor, not with page numbers. The beta List Session Thread Events endpoint of the Claude API (`GET /v1/sessions/{session_id}/threads/{thread_id}/events`) takes an optional query parameter named `page`, which is a string. Each response can include `next_page`, an opaque cursor for the following page, with a value like `page_MjAyNS0wNS0xNFQwMDowMDowMFo=`. Opaque means that you shouldn't parse or construct it; send it back unchanged as `page`. When there are no more results, `next_page` is null, and that is your signal to end the loop.